A parking-garage assistant needs Claude to call two functions, one that checks free spaces and one that books a spot, and also to reach a billing system exposed through an MCP server (a server that offers tools to a model). The Rust developer searches the crate for ready-made code that runs those calls automatically and finds none.

Anthropic's Rust SDK, in beta, lacks three helpers: a tool runner, MCP helpers and refusal fallback middleware. Each has a substitute.

- **Tool runner:** write the tool-use loop manually, so the garage code itself runs the space and booking functions.
- **MCP helpers:** use the MCP connector, or declare the billing server's tools as the application's own tools.
- **Refusal fallback middleware:** use server-side `fallbacks`, or retry on the fallback model yourself on a platform that doesn't have it.